`peer_info()` on an rmcp session gives a Rust Model Context Protocol (MCP) client access to the negotiated protocol version, through the `protocol_version` field of the info it returns. The info may be absent, so the tutorial's Rust client (2026-07-28) maps over it and substitutes `"unknown"` when nothing is there. After connecting, the client prints that version on one line with the server's tool names, held in `tool_names`.

```rust
let protocol_version = session
    .peer_info()
    .map(|info| info.protocol_version.to_string())
    .unwrap_or_else(|| "unknown".to_string());
println!("Connected over protocol {protocol_version} with tools: {tool_names:?}");
```